**We have exactly one AWS account. What do I type for AWS account ID when connecting storage?** *First time through Enterprise Frontier Safeguards.*

Probably nothing. The Claude Console's **Connect storage** dialog fills in **AWS account ID** for you, using the ID of the AWS account where you signed up for Claude Platform on AWS. If that account is also where your bucket will be created, leave the value as it is.

The field needs editing in one case: you want the Enterprise Frontier Safeguards bucket in a different AWS account. Then replace the prefilled ID with that account's ID. Either way, workspaces can use the bucket once **Test setup** passes. Enterprise Frontier Safeguards is in beta.